**File verdict timeout (ms)** is the time limit that an organization sets for its AI security server to return a verdict on a claude.ai upload. It belongs to file checks, an Inference hooks feature in beta for Claude Enterprise organizations. While the server works on its answer, the upload waits. A different setting, **Failure handling**, determines what happens if the server doesn't answer.